Priya maintains a PHP service that turns invoices into typed objects, and her custom class loader logs every name that it is asked to find. The log kept showing requests for a class called `string`, which isn't a class at all.

The requests came from the Anthropic PHP SDK (anthropic-sdk-php). Its `StructuredOutputModel` helper has a `fromArray()` method, and that method used to look up the class of every property that had a value. Those lookups asked PHP's autoloaders for built-in type names such as `string`.

Version 1.21.0, released on 2026-12-14, changed this as a performance improvement: `fromArray()` began looking up a property's class only when the property's value is an array. Priya's fix is to upgrade to 1.21.0 or later, after which properties holding non-array values trigger no class lookup in `fromArray()`.